The `zoom-oauth` skill in the Zoom plugin for Claude includes a decision tree titled "Which Flow Should I Use?". It opens with "What are you building?" and has three branches. Backend automation on your own account leads to Server-to-Server (S2S) OAuth. A chatbot only, in Team Chat, leads to the Client flow. An app for other users or accounts leads to a second question, whether the device has a browser: no selects the Device Flow, and yes selects the authorization code flow.